A paid Claude subscription enhances the chat experience with Claude, for example through more usage and priority access during high-traffic periods. The Claude API, which developers use to build applications and integrations on Claude models, is billed separately from that subscription. One qualification applies to Claude Max, Ultra, and Team plans, which include monthly credits for the Claude API.